**"New environment", "Add environment", and "Save changes"**

**New environment**, in the environment selector at claude.ai/code, opens the dialog for creating a Claude Code cloud environment. Fill in the form and select **Add environment**; your new session then uses it. To edit an existing environment, hover over its row, select the settings icon that appears on its right, and finish with **Save changes**. When adding an environment or editing one of your own, the **Network access**, **Setup script**, and **Environment variables** rows each open that setting.